Caterers dictate large orders to a purchasing assistant, and Claude passes the items to a tool that creates a supplier order. With long menus the response ends abruptly, and the developer has written code that tries to patch the chopped output.

The logs show the cause: `stop_reason` is `max_tokens`. The `max_tokens` parameter of a Claude API request limits the response's length, and the response hit that limit during tool use. The remedy is to retry the request with a higher `max_tokens` value, which gives Claude room to finish. If the first attempt used this setting:

```json
{ "max_tokens": 1024 }
```

the retry might use this one:

```json
{ "max_tokens": 4096 }
```

The assistant should check for this stop reason before acting on a response, and resend with the larger limit in place of running the patching code.